**My thinking blocks are empty. Can I see how Claude got its answer, and will that cost more?**

*I send `thinking={"type": "adaptive"}` to the Claude Messages API and get a thinking block with a signature but no text.*

The text is hidden by default. Thinking is the reasoning Claude does before it answers, returned in separate thinking blocks. Add `display` with the value `"summarized"` inside the `thinking` parameter, and each block is filled with a readable summary:

```python
thinking={"type": "adaptive", "display": "summarized"}
```

That line is an argument to `client.messages.create` in the Python SDK. Summaries serve two purposes well: letting users follow Claude's reasoning, and debugging a prompt. Turning them on doesn't change the bill, because the cost is identical with or without the summary.